Priya maintains a scheduling library and wants proposed security fixes checked against her test suite, which needs packages that have to be downloaded first.

In the Claude Security plugin's GitHub Action, the agents that check a fix may run the repository's tests. They do so in a sandbox where downloads and services fail and the home folder is hidden, so nothing can be fetched at test time. Priya installs what the tests need in an earlier step, guards it with the action's condition for external branches, and changes no tracked file there.

Her workflow follows Anthropic's sample, which has two jobs, and only the second one runs tests. In that layout the install step uses this condition:

```
(github.event.pull_request.head.repo.full_name == github.repository || !github.event.pull_request) && github.job != 'claude-security'
```